A mobile developer has Claude models deployed in Azure and working credentials, but he hasn't yet told his terminal assistant to send its requests there. Two environment variables enable Microsoft Foundry in Claude Code.

The first, `CLAUDE_CODE_USE_FOUNDRY=1`, turns the integration on. The second identifies the resource, either by name in `ANTHROPIC_FOUNDRY_RESOURCE` or by full base URL in `ANTHROPIC_FOUNDRY_BASE_URL`. He replaces `{resource}` with his Azure resource name. In Bash or Zsh:

```bash
export CLAUDE_CODE_USE_FOUNDRY=1
export ANTHROPIC_FOUNDRY_RESOURCE={resource}
# Or provide the full base URL:
# export ANTHROPIC_FOUNDRY_BASE_URL=https://{resource}.services.ai.azure.com/anthropic
```

His teammate on PowerShell uses:

```powershell
$env:CLAUDE_CODE_USE_FOUNDRY = "1"
$env:ANTHROPIC_FOUNDRY_RESOURCE = "{resource}"
# Or provide the full base URL:
# $env:ANTHROPIC_FOUNDRY_BASE_URL = "https://{resource}.services.ai.azure.com/anthropic"
```

`ANTHROPIC_FOUNDRY_RESOURCE` takes the name alone; Claude Code refuses a URL or host name there when a message is sent.